A teaching assistant named Tomás is helping a room of students through Anthropic's agent-sdk-workshop repository. One student waves him over, convinced that her download is broken. She opened `config.py` for her exercise and found every option commented out and no instructions for the agent at all, while her neighbor's file was full.

Nothing is broken. She picked the Freeform breakout, the workshop exercise subtitled "Build Your Own," and it ships with nothing pre-selected. Its `config.py` holds commented-out stubs and an empty system prompt, the text that instructs the agent. Her neighbor chose one of the other breakouts, which give a pre-configured starting point with tools selected, a prompt written and mock data supplied.

Tomás explains her options. She can switch to a pre-configured breakout, or she can stay with Freeform, uncomment one tool category and write a short prompt of her own.